**Both `ANTHROPIC_API_KEY` and `ANTHROPIC_AUTH_TOKEN` are set in my shell. Which one gets sent when I manage workspace members?**

The API key is sent. The Anthropic SDK and the `ant` CLI both choose `ANTHROPIC_API_KEY` when the two variables are present. To authenticate Admin API calls, such as adding or removing workspace members, with an access token that has the `org:admin` scope, unset the key first and put the token in `ANTHROPIC_AUTH_TOKEN`:

```bash
unset ANTHROPIC_API_KEY
export ANTHROPIC_AUTH_TOKEN="your-org-admin-access-token"
```

This matters most when the leftover key is scoped to a single workspace. The Admin API workspace endpoints don't accept such keys, so the call won't work even though a suitable token is in the environment.